Learning what an agent did and keeping it from doing the same thing again are the two goals after a flag from risk detection in Claude Managed Agents. Take a support triage agent: a ticket contained hidden instructions, the agent followed them, and the session is now high-risk. The administrator opens the findings, reads the finding and checks its evidence, applies the recommended fix, and updates the agent's existing sessions. Those four steps, in that order, make up the investigation of a flagged agent.